**Scite ranks research somehow. Open-source algorithm, I assume?**

No. Scite's listing in the Claude marketplace calls its ranking model proprietary. The listing describes it as a "proprietary citation-based ranking model" that works behind the scenes, which means the ranking draws on citations and belongs to Scite. By the listing's account, the model gives priority to trustworthy, validated research. The purpose it states is helping users "move beyond claims to evidence." These are Scite's own descriptions of the model as they appear on its Claude marketplace page at claude.com/marketplace/plugins/scite.